The Zoom plugin's Whiteboard MCP reference gives two pieces of practical guidance on authentication for Zoom Whiteboard MCP (Model Context Protocol). First, use user OAuth as the starting choice. Second, rely on Server-to-Server (S2S) OAuth only after confirming that the app can mint tokens and execute tools with the required Whiteboard scopes. The Zoom plugin is a partner-built Claude plugin in the anthropics/knowledge-work-plugins repository.